**Two jobs started, one reported, nothing to reply to**

Claude launched a lint job and a test job as async tool calls on the Claude API. It summarizes the lint output and stops, without calling the `wait` tool, while the tests continue. Nothing has gone wrong, and the same thing can happen when Claude responds to a user's question. Once the tests produce output, the application sends it as a late result, a `tool_result` block for the earlier call, in a new `user` message. No other content is needed there, except after an empty response, which is handled differently. This is how a conversation resumes after `end_turn`.